**We practice test-driven development, so the tests are the spec. Shouldn't Claude be told to satisfy them no matter what?**

Anthropic's sample prompt against hardcoding, written for current Claude models (including Claude 4.6 and later and Claude Haiku 4.5), takes the opposite position. It treats tests as a check on correctness and asks Claude for a principled implementation that is robust, maintainable, and extendable. The key lines are:

```text
Tests are there to verify correctness, not to define the solution.

If the task is unreasonable or infeasible, or if any of the tests are incorrect, please
inform me rather than working around them.
```

"No matter what" leaves no room to report a bad test. Under the sample wording, an incorrect test, an unreasonable task, or an infeasible task is something Claude brings to you instead of coding around it.